**CoCounsel Legal (Thomson Reuters) connector**

CoCounsel Legal (Thomson Reuters) is a connector used for legal research memos in Claude Cowork. It surfaces relevant case law and regulatory guidance from authoritative content, so that every citation in the memo is verifiable. Connectors let Claude work directly with a user's systems. The user adds one for each tool Claude should use and stays in control of permissions and access.